Can an Opus model still serve requests after a newer Opus model has become current? It can, and one such case is the model that came out on February 5, 2026. That model remains available, although Anthropic suggests that its users think about moving to Claude Opus 5.6, the current model in the Opus line. The older model is Claude Opus 4.6, and its status reads Active (legacy).